**I'm new to Zoom's REST APIs. I have the ID of one cobrowse session and just want to look up information about it. Which call do I make?**

Use the "Get session details" endpoint of the Zoom Cobrowse SDK API:

```
GET /cobrowsesdk/sessions/{sessionId}
```

The part in braces, `{sessionId}`, is a placeholder that you replace with your session's ID, and the path is relative to the base URL `https://api.zoom.us/v2`. Its operation ID, the name that the OpenAPI document gives the call, is `Getasession`. The Cobrowse SDK API reference in the partner-built Zoom plugin, in Anthropic's knowledge-work-plugins repository, lists it under the Sessions tag. That reference also advises checking the Zoom API Hub operation page for the exact scopes before you implement the call.